**Q: I created a Zoom user moments ago and my create-meeting call came back 404. What does the Zoom plugin's example make of that, and which other failures does it handle?**

A: The Zoom plugin's `createMeetingForUser` example, in the "User and Meeting Creation Chain" use case of Anthropic's knowledge-work-plugins repository, reads a 404 from `POST /users/{userId}/meetings` as the user being not found or not active. A freshly created user who hasn't activated yet fits that second case. A 429 is treated as the rate limit being exceeded, and any other error is rethrown unchanged:

```javascript
if (error.response?.status === 404) {
  throw new Error(`User ${userId} not found or not active`);
}
if (error.response?.status === 429) {
  throw new Error('Rate limit exceeded. Try again later.');
}
throw error;
```